Before a fitness studio's developer saves uncompressed class video from a Windows app on the Zoom Video SDK, he wants to know how many bytes one 1280×720 picture will take.

The Raw Video Capture example in the partner-built Zoom plugin, part of Anthropic's knowledge-work-plugins repository, gives the formula for a YUV420 (I420) frame: total size = width × height × 1.5 bytes. The factor 1.5 comes from the layout. The Y plane, which holds brightness, uses width × height bytes, and the U and V color planes each use a quarter of that. A 720p (1280×720) frame therefore takes 1,382,400 bytes, about 1.3 MB. That total is made up of a 921,600-byte Y buffer, a 230,400-byte U buffer and a 230,400-byte V buffer. Multiplying 1,382,400 by his frame count gives the size of a raw 720p file.